A hobbyist named Jun is writing a small Model Context Protocol (MCP) client to browse a recipe server. The first reply contained some resources and a field reading `"nextCursor": "eyJwYWdlIjogM30="`. Jun simply repeated the original request, hoping for the rest.

To continue MCP pagination, the client must return that token. `nextCursor` is an opaque cursor marking a position in the result set, and its value goes into `params.cursor` of the next list request:

```json
{
  "jsonrpc": "2.0",
  "id": "124",
  "method": "resources/list",
  "params": {
    "cursor": "eyJwYWdlIjogM30="
  }
}
```

The names differ by direction: the response says `nextCursor`, and the request says `cursor`. This example omits the `_meta` request metadata for brevity. Under specification version 2026-07-28, every real request MUST include the required `_meta` fields, so Jun adds them to this follow-up request as well.